A weather tool naturally produces an object, and an addition tool produces a number, but both values should be turned into strings before going back to Claude. Inside a TypeScript tool's `run` function, the conversion looks like one of these:

```typescript
return JSON.stringify({ temperature: "20°C", condition: "Sunny" });
```

```typescript
return String(input.a + input.b);
```

The Python equivalents are `json.dumps({...})` and `str(a + b)`. Encoding structured data this way is the rule for tools executed by the beta tool runner in Anthropic's SDKs.